With Amazon Bedrock Mantle, Claude Platform on AWS, or Google Cloud's Agent Platform reached through an LLM gateway, a `401` response can make Claude Code request a new credential from your helper, while a `403` doesn't. The matching variable has to be set: `CLAUDE_CODE_SKIP_MANTLE_AUTH`, `CLAUDE_CODE_SKIP_ANTHROPIC_AWS_AUTH`, or `CLAUDE_CODE_SKIP_VERTEX_AUTH`, in that order. In addition, `ANTHROPIC_AUTH_TOKEN` must be unset and the helper's output must be the credential in use. This behavior of the `apiKeyHelper` setting requires Claude Code v2.1.318 or later.